**I only want my Claude Code GitHub-triggered task to run on some pull requests. What can I narrow by, and if I add two conditions, is either one enough?**

Use pull request filters on the GitHub trigger of your cloud scheduled task (a research preview feature). One match is not enough: all filter conditions must match before a new session starts.

The fields you can filter on are:

- **Author**: the PR author's GitHub username
- **Title**: the PR title text
- **Body**: the PR description text
- **Base branch**: the branch the PR targets
- **Head branch**: the branch the PR comes from
- **Labels**: labels applied to the PR
- **Is draft**: whether the PR is in draft state
- **Is merged**: whether the PR has been merged

A Base branch filter combined with a Labels filter therefore triggers only on PRs that satisfy both.